An engineering manager at an education company keeps telling his team to test their lesson-slide generator more rigorously. The team's feedback on its output rarely gets beyond "I don't like it," and nobody knows how to measure that reaction.

The Code with Claude session on eval-driven agent development, listed by Anthropic for San Francisco, addresses this gap. Its description calls "Build better evals" the most repeated advice in AI engineering, where evals are scored tests of a system's output. It says the hard part is doing this when the output is a slide deck. The stated goal is that attendees leave knowing how to turn "this looks bad" into a number they can move, with a working eval loop to prove it. The loop described runs as a 45-minute exercise: a Managed Agent generates decks, attendees score it against SlidesBench, and they revise the prompt based on what fails.